**Reading the signals: what Amazon Bedrock tells you about a model and ZDR**

Evidence that a Claude model works with zero data retention (ZDR) in an opted-in AWS account arrives at two moments: before the account's retention mode changes to `none`, and after. The mode `none` makes Amazon Bedrock block models that would store requests or responses.

The first evidence comes from the request under "Check a model's effective mode and allowed modes" in AWS's data retention guide, available only on the `bedrock-mantle` endpoint. The second comes from a test request, which is needed only for models that the check didn't find.

| Moment | Signal | Next move |
| --- | --- | --- |
| Before the change | `allowed_modes` includes `none` | The account can use the model with ZDR. |
| Before the change | `allowed_modes` lacks `none` | Keep the mode as it is, and contact your Anthropic account team. |
| Before the change | Model not found | Test the model once the mode is set. |
| After the change | The test request gets an answer | The account can use the model with ZDR. |
| After the change | `ValidationException` about the retention mode | Restore the mode that you noted beforehand, and contact the account team. |

The third row is easy to misread as a refusal. Amazon Bedrock might offer the model only on `bedrock-runtime`, where the check request doesn't exist, so the question stays open until the test.

The table applies in each AWS region that you use. It doesn't apply where the account or project serves Claude Fable: leave the mode unchanged there and contact the account team, since `none` can block that model. For an account or project set up for Enterprise Frontier Safeguards, ask the account team before any mode change.